**Q: I'm new to Anthropic's ai-governance-legal plugin. When its policy-starter skill writes an AI policy, what does each part of the policy look like?**

Claude is told to draft only the sections you picked, keeping the order of the scope checklist, which is the ten-item list of possible sections offered before drafting begins. Each drafted section has four components. It opens with a header and a scope sentence. Next come the substantive rules, adapted from the cited model policies. Wherever a rule is adapted from a specific source, it carries an inline attribution such as `[ABA Formal Op. 512]`. Open questions for the attorney sit at the bottom. If you chose items 9, 2 and 5, the draft would therefore present them as 2, 5 and 9.